**Stopping and deleting model reply records**

A self-hosted Claude Managed Agents server can be told to stop recording each model reply and to remove the existing records from the database for good. The removal usually finishes within 2 hours of the last restart, and it leaves copies in backups untouched. The cost is traceability: the server loses the ability to link a reply to its session. To make this change, give `store.model_request_retention_days` the value `0`.